An operations specialist at an investment bank is writing an internal guide for deal teams. She needs the exact names of everything Claude can call once it is connected to the bank's Intralinks data rooms.

The Claude marketplace page for Intralinks DealCentre AI, an MCP server that connects Claude directly to a user's deals, lists ten tools:

- `ask_deal_ai`
- `create_document_request`
- `get_all_deals`
- `get_data_room_index`
- `get_deal`
- `get_deal_activity`
- `get_deal_contents`
- `get_document_insights`
- `search_deal_contents`
- `submit_question`

The listing describes the server's overall capabilities as listing and inspecting deal records, browsing and searching folders, pulling AI-generated document insights, answering questions from the deal's documents, reviewing document activity on advisor-side deals, submitting or proposing due diligence questions on buyer-side deals, and creating document requests.